More accurate answers, faster responses and lower API spending are all outcomes that a Claude customer support system can pursue with one change, provided that its context requirements are extensive. The change is to retrieve relevant information for each query so that prompts no longer hold everything. Known as Retrieval Augmented Generation (RAG), this method has been shown to deliver those three gains in context-heavy support systems.